The Vercel plugin for Claude Code responds to ordinary sentences as well as to slash commands. Its claude.com marketplace listing gives two examples: "deploy my app to Vercel" and "check my deployment logs". Saying either one triggers the plugin's capabilities, offering an alternative to typing commands such as `/deploy` or `/vercel-logs`.